**Expect an immediate call after the reminder**

Roughly three in four Sonnet attempts (74 percent) and nearly all Claude Haiku 4.5 attempts (98 percent) turned to the advisor model as soon as they were reminded, in Anthropic's tests with the reminder placed at turn 2. Since a reminded executor usually called at once, the turn you choose deserves care: an early call can come before the executor has gathered context. The reminder is the mid-conversation nudge used with Claude's advisor tool, which is in beta under the `advisor-tool-2026-03-01` header.